**Trusting both folders so that listed skills load**

Claude Code v2.1.349 or later loads skills, commands and subagents from a listed outside folder once both that folder and the project are trusted. After listing it, launch Claude Code inside the outside folder and accept any trust dialog. Then launch in the project, where accepting a trust dialog must be followed by a restart. Choosing **Yes, and remember this directory** in `/add-dir` from this project already creates the listing. Otherwise write it under `permissions.additionalDirectories` in `.claude/settings.local.json`. Projects outside a Git repository, or whose file Git has ever tracked, need the `--add-dir` flag.